Comparing a session's tracked list cost with its budget is possible from one event in Claude Managed Agents (beta). That event carries the usage totals, plus the budget for any session that has one. Its numbers are a cumulative snapshot for the whole session, and the budget amount is in cents ("500" is $5). The event type is `session.usage`.